**I recall the Long-Horizon Coding Agent Demo stopping after at most seven hours and pushing commits every five minutes by default. Correct?**

Both recollections are right. In Anthropic's archived Long-Horizon Coding Agent Demo, `SESSION_DURATION_HOURS` sets the maximum agent session length and defaults to `7.0`. `PUSH_INTERVAL_SECONDS`, which controls how often commits are pushed, defaults to `300`, or five minutes. Screenshots follow the same default cadence, because `SCREENSHOT_INTERVAL_SECONDS` is also `300`. All three can be set in the `Makefile` or through the environment, or overridden when launching, as in `make launch PROJECT_NAME=myapp SESSION_DURATION_HOURS=2.0`, where `myapp` is a placeholder project name.